The config validator at a language-learning comics publisher accepts a model ID only if it contains "opus" or "sonnet". An editor tried `claude-haiku-5-5` for the caption-checking agent and was told it was invalid.

The validator is too narrow. Claude Managed Agents, a beta feature, supports three more model families besides Opus and Sonnet:

- Fable: `claude-fable-5-2`, `claude-fable-5-1`, `claude-fable-5`
- Mythos: `claude-mythos-5-2`, `claude-mythos-5-1`, `claude-mythos-5`, `claude-mythos-preview`
- Haiku: `claude-haiku-5-5`, `claude-haiku-4-5-20251001`

An explicit list of these nine IDs, added to the Opus and Sonnet entries, is safer than a looser pattern, because the names aren't uniform. `claude-mythos-preview` has no version number, and `claude-haiku-4-5-20251001` ends in a date. With the list in place, the editor's choice of `claude-haiku-5-5` passes.